Adding a third product to a cost report that is already being paged means starting over. In the Claude Enterprise Analytics API, the wider filter is written by repeating the bracketed name once per value:

```
products[]=chat&products[]=claude_code&products[]=cowork
```

Sending this along with a cursor from the earlier two-product query yields a 400 error, so the new request goes out with no cursor and begins at page one. A change to `group_by[]`, `order_by`, the date range, or any filter has the same result, because pagination cursors on the cost and usage endpoints are bound to their original query.